**Q: Why did MCP bother changing elicitation enums, and is multi-select much extra work for client authors?**

SEP-1330, the Final proposal created 2025-08-11, gave standards compliance as its first reason: the new patterns align with the official JSON Schema specification and work with existing JSON Schema validators, whereas the older `enumNames` property is non-standard. Flexibility was the second reason, since the schemas support plain enums and enums with display names, for both single and multiple choice. On effort, the proposal pointed to a client implementation in fast-agent, which showed that a group of checkboxes adds minimal overhead compared with a single checkbox. SEP-1330 is kept as a historical record, and the current MCP specification holds the binding requirements.